**Devices endpoints in the Zoom Meetings API**

The Devices tag of the Zoom Meetings API, per the partner-built Zoom plugin's reference (anthropics/knowledge-work-plugins), has operations to list and add devices, get ZDM group info, get, change or delete one device, assign a device to a group, and change a device's association. The group-assignment operation ID is spelled `assginGroup`.

```
GET     /devices                           listDevices
POST    /devices                           addDevice
GET     /devices/groups                    Getzdmgroupinfo
GET     /devices/{deviceId}                getDevice
PATCH   /devices/{deviceId}                updateDevice
DELETE  /devices/{deviceId}                deleteDevice
PATCH   /devices/{deviceId}/assign_group   assginGroup
PATCH   /devices/{deviceId}/assignment     changeDeviceAssociation
```